Every night, a script at a greenhouse-sensor company sends the day's readings to Claude and gets back a short summary for each grower. It calls `InvokeModel`, one of the two APIs (the other is `Converse`) on Amazon Bedrock's `bedrock-runtime` endpoint. Sales has just signed forty more farms, and the developer who wrote the script has been asked what the extra summaries will cost. So far he has been guessing from memory.

To check what Claude costs on `bedrock-runtime`, he can consult the Amazon Bedrock pricing page that AWS publishes:

https://aws.amazon.com/bedrock/pricing/

That page suits his case because the script's traffic goes through Bedrock. He opens it and builds the estimate from what he reads there. If he wants more, AWS's Bedrock pricing guide and Anthropic's "Cloud platform pricing" in the Claude Platform documentation cover pricing too.